A developer changes the model named in a Claude API request and touches nothing else. If the request never said how much work the model should do, a second thing may have changed silently, since the new model can start from a different default level than the old one. The remedy is to set effort explicitly in each request, so that the amount of thinking, text and tool calling is a chosen level and not one inherited from the model's default.